Text is not the only type of interaction that a Model Context Protocol (MCP) server can request from a language model through its client. Audio and image-based interactions are possible as well, and the server has the option of adding context from MCP servers to the prompt. These abilities belong to the Sampling feature, which protocol version `2026-07-28` deprecates in favor of direct integration with LLM provider APIs.